`"success"` appears as the `sync_status`, `"directory"` as the `source`, and `"auto_install"` as the `default_installation_preference` in one sample plugin marketplace record. In the same record, the nested `owner.type` is `"organization"`, while the top-level `type` is `"plugin_marketplace"`. These are the values in the example 200 response of Get Plugin Marketplace, a Claude API endpoint in the Plugins API that only Claude Enterprise organizations can call.